A platform architect at a delivery service argues that a hijacked agent could do little harm, because an intruder would need thousands of requests and would hit several throttles along the way. His reviewer is unconvinced.

Anthropic's "Zero Trust for AI Agents" guide sides with the reviewer. Once approved actions, prohibited actions, escalation triggers and scope limits are in place, it says to identify the effective blast radius, meaning what could go wrong if the agent or system were compromised.

The guide applies the "impossible vs. tedious" test here. A containment plan that relies on friction, such as the attacker having to make a lot of requests or bypass several rate limits, should be assumed to fail. The architect's plan rests on friction. If the risk is still unacceptable under that assumption, he should adjust the earlier settings to further restrict what the agent can do.